Step 1 of the outreach-composer skill, which belongs to Anthropic's Small Business plugin, is titled "Learn the voice before writing anything." It tells Claude to read the shared voice profile first, a saved description of how the owner writes. When a profile already exists, Claude is to use it and skip straight to Step 2, where messages are grounded in prospect details. The skill's stated reason is that rebuilding the profile every time wastes the owner's patience and produces drift.